The developer of a board-game rules chatbot added a new server's address block to Claude's permitted networks, read the list from that server seconds later, saw it succeed, and switched production over. The chatbot's requests began returning 403.

That test proved too little. The Admin API's IP allowlist endpoints (beta, header `anthropic-beta: admin-ip-allowlist-2026-10-22`) follow a change within seconds, while other traffic can take up to 15 minutes, and some Claude Enterprise connections take longer. A safe move keeps both ranges listed until it is finished:

1. Add the new range without removing the old one.
2. Wait about 15 minutes, then confirm that the apps and traffic being moved work from the new range.
3. Move the traffic.
4. Remove the old range, sending that request from an address that remains on the list.

For step 2, the chatbot's own calls are the ones to try.